**Choosing a warm-up strategy from your traffic pattern (Claude API prompt caching)**

Pre-warming sends a system prompt or tool definitions to the Messages API ahead of users, so the first real request can find the prefix cached and start responding sooner. Which approach fits depends on when requests arrive.

**Users arrive right after launch.** Send one `max_tokens: 0` request when the application starts, wait for it to complete, and then open the app to traffic.

**Short quiet spells occur.** A pre-warmed entry has the normal time-to-live, 5 minutes by default. Schedule a new pre-warm at least every 5 minutes to keep it available.

**Gaps between requests run longer than 5 minutes.** Use the 1-hour cache duration instead of repeating a warm-up every 5 minutes. It suits prompts used less often than every 5 minutes but more often than hourly.

**The work runs through the Message Batches API.** This technique is unavailable, since a batch rejects `max_tokens: 0`. Little is lost: time-to-first-token does not apply to batch processing, and a cache entry written inside a batch would probably be gone before the follow-up request ran.

**Existing code warms with `max_tokens: 1`.** That workaround produces a single-token reply that nobody uses. Switch to `max_tokens: 0` where the request permits it: no output is produced, no output tokens are billed, and the intent is unambiguous. Requests that stream, enable extended thinking, set `output_config.format` or force a tool through `tool_choice` do not permit it.

In each case that uses a pre-warm, a cache write is charged if the prefix is not already cached.